**So with Claude for Financial Advisors, Claude is the one advising my clients now, right?**

No. Anthropic describes the division of labor the other way: Claude handles the supporting work, and the human advisor gives the advice. The page for Anthropic's webinar "Inside Claude for Financial Advisors" puts it to advisors in two sentences: "Claude does the heavy lifting. You give the advice." The product's ready-made workflows cover meeting prep, follow-ups, updates to the firm's CRM (customer relationship management system) and compliance checks. Anthropic also lists advisor approval on every action among the product's controls for regulated firms.